`lti_course_projects_enabled` and `inline_visualizations_enabled` are update types that the Claude Compliance API returns from `GET /v1/compliance/activities`. The first marks a change to an organization's LTI course projects setting, and the second marks a change to its inline visualizations setting. Each is an entry in the `updates` array of a `ClaudeOrganizationSettingsUpdated` activity, with optional `current_value` and `previous_value` fields that hold a boolean or null.

```json
{
  "type": "inline_visualizations_enabled",
  "current_value": true,
  "previous_value": false
}
```